# Code review: a handler that abandons the AWS account too early

A pull request adds Python advice for failed checks on an Amazon S3 bucket registered as External Storage (customer-owned storage for Enterprise Frontier Safeguards, beta) through the Admin API. `failed_checks` comes from `error.details.failed_checks`.

```python
def advise(failed_checks):
    first = failed_checks[0]
    if first["check"] == "already_registered":
        return "Open a new AWS account"
    if first["message"].startswith("Anthropic could not assume the verify role"):
        return "An AWS organization policy is blocking Anthropic"
    return "Fix each message and resend"
```

**Comment 1: the account can stay.** `already_registered` signals that another Anthropic organization has used part of this setup (a deleted organization's External Storage can count), or that the bucket name is in use in a different AWS account. Where another organization has used this account, confirm that the setup file was deployed for this bucket and call activate again. If it still fails, or nobody else used the account, register a new bucket name with a key and roles of its own. Tell the Anthropic account team if the replacement fails the same way.

**Comment 2: the function ignores which request failed.** Attach can report `already_registered` too. For `safeguards_storage`, comment 1 applies. For `transcripts_storage`, the advice must be to contact the account team. With fixed role names, the failure at attach can additionally mean that another organization has used the AWS account.

**Comment 3: the policy is the last suspect.** For the verify-role message at activation, look at IAM role names first. A new bucket with fixed names such as `anthropic-efs-ingest` fails the check, and needs the External Storage deleted, a new bucket name registered, and the setup file used. Second, confirm the setup came from Anthropic's setup file. Only third, check for an organization policy.

**Verdict:** changes requested.